Every `thinking` block that Claude Haiku 5.5 returns through the Claude API belongs to the account that made the request. A `thinking` block is the content block that the model's thinking produces, and it can appear at the start of a response because adaptive thinking is on by default for this model. Such a block works when it is sent back from the account that generated it. It also works from an account linked to that one. It does not work from any other account.